A greeting-card app sends Claude Opus 5 the same four-sentence instruction, about 90 tokens long, before every request for a birthday verse. The developer tries to have that text stored and reused at a lower price, and sees no discount.

The instruction is too short for prompt caching, the feature that stores a repeated prompt so later requests read it cheaply. On Claude Opus 5 the minimum cacheable prompt length is 512 tokens, and a prompt below that length cannot be cached.

The check is to compare the length of the repeated prompt, in tokens, with 512. The 90-token instruction falls well under. If the app later adds a house style guide and sample verses that bring the prompt to 512 tokens or more, it becomes cacheable on `claude-opus-5`, with cache reads at $0.50 per million tokens.